**Briefing: the CMS Coverage Connector for Claude**

The Claude marketplace carries a plugin listed as "CMS Coverage", described in one line as "Access the CMS Coverage Database". Its fuller name is the CMS Coverage Connector. Through it, Claude gains access to Medicare Part B coverage policies held in the CMS Coverage Database. Those policies include two named kinds of determination: National Coverage Determinations, abbreviated NCDs, and Local Coverage Determinations, abbreviated LCDs.

**Tools.** Eight tools come with the connector, and most of their names share one of two prefixes.

- Four begin with `search_`: `search_articles`, `search_lcds`, `search_nca_cals` and `search_ncds`.
- Two begin with `get_`: `get_contractors` and `get_ncd`.
- The remaining two follow neither pattern: `sad_exclusion_list` and `whats_new_national`.

The abbreviations for the two determination types show up in the tool names. NCD appears in both `get_ncd` and `search_ncds`, while LCD appears only in `search_lcds`.

**License terms.** The connector's server may return data that is governed by third-party license agreements. Those agreements include the ones available at https://api.coverage.cms.gov/v1/metadata/license-agreement/. The word "including" in the marketplace notice means that the agreements at that address are not presented as the complete set. Acceptance is tied to the act of connecting: the listing states, "By connecting to this server, you understand and agree to abide by any applicable agreements." A user who adds the CMS Coverage Connector to Claude and connects to its server therefore takes on whichever of those third-party agreements apply.